**Design note: limiting damage in Claude Code Remote Control and cloud sessions**

Remote Control sessions and Anthropic-hosted cloud sessions work differently, and this note records one set of limits for each.

*Remote Control.* Here the web interface attaches to a Claude Code process that is running on the user's own machine. All code execution and all file access stay local, and neither cloud VMs nor sandboxing take part. What crosses the network is session traffic, which travels through the Anthropic API over TLS. To keep the conversation in sync across devices, the session transcript is stored on Anthropic servers while the session is connected.

The connection does not depend on one broad credential. It uses several credentials that are short-lived and narrowly scoped, each restricted to a specific purpose and each with its own independent expiry. The aim is a small blast radius, meaning that one compromised credential can do only limited harm.

*Anthropic-hosted cloud sessions.* For repository changes, two parties set the limits. The GitHub proxy, the Anthropic proxy that carries a session's GitHub traffic, turns away branch deletions and any push that is not a branch, a tag for example. GitHub then determines which branches the session may update, by evaluating the repository's branch protection rules and rulesets against the GitHub access the user connected.

One consequence should be kept in mind when connecting that access. A rule that the connected access can bypass doesn't stop a session's push, so a session is held only by the rules that bind the access it was given.